A refusal or a truncated reply in a Claude API Message Batch doesn't show up as an errored result. In the Ruby SDK both are included in the `:succeeded` type, so a Ruby program that looks only at the type would accept them as complete. The field to check on each succeeded result is `result.message.stop_reason`.

```ruby
stop_reasons = {}
client.messages.batches.results_streaming(batch.id).each do |entry|
  result = entry.result
  stop_reasons[entry.custom_id] = result.message.stop_reason if result.type == :succeeded
end
```